Should a user's prompt be blocked, or go through uninspected, when the service meant to check it gives no answer? A Claude Enterprise organization decides that for its AI security server, the HTTPS service that returns allow or deny verdicts on governed requests. The same choice governs a server that can't be reached, one that replies with an error and one that runs past the timeout. In Inference hooks, the choice is recorded in the failure handling setting.